**Q: I work in investor relations. As I read Anthropic's investment firm guide, Claude would handle questionnaires and letters, but the relationships remain ours. Have I got that right?**

That is the split the guide describes. Anthropic's "The AI investment firm" places investor relations in the back office and has Claude take on questionnaires, letters and a third task, meeting prep. Investor relationships stay with the team, and messaging does too. The assignment appears in the chapter "The new operating model", which lists, for each seat at a financial firm, the work that Claude takes on and the work that people keep.